A long chain of tool calls that neither a client nor a worker (the tool-running process) ever answers eventually gets cut off in self-hosted Claude Managed Agents. This happens, for example, when every call an agent makes goes to an MCP tool. After 500 such replies in a row on the primary thread, a count that isn't configurable, the turn stops and reports `tool_use_limit_reached_error`. The work resumes when the session receives a `user.message`. Automating that step without a session budget lets the session spend any amount.